**Our company runs on Outlook. Is Claude's Gmail connector the thing I use for email?**

No. If your organization uses Outlook, go with Claude's Microsoft 365 connector instead. A connector is an integration that gives Claude access to an outside service, and the Gmail one is built around Google: you sign in with your Google account, and Claude accesses only data from the Google account you connected. For organizations whose email is in Outlook, Microsoft 365 is the connector to look at.